**Q: Go SDK. How do I add a credential to a vault, then see all the credentials in it?**

Call `New` to create and `List` to enumerate, both on the beta service `client.Beta.Vaults.Credentials` in the Anthropic Go SDK. Each method takes a context, the vault's ID and its own params struct:

```go
var newParams anthropic.BetaVaultCredentialNewParams // fill in
cred, err := client.Beta.Vaults.Credentials.New(ctx, vaultID, newParams)

var listParams anthropic.BetaVaultCredentialListParams
page, err := client.Beta.Vaults.Credentials.List(ctx, vaultID, listParams)
```

`New` sends POST /v1/vaults/{vault_id}/credentials, and `cred` is a `*anthropic.BetaManagedAgentsCredential`. `List` sends GET to that same path, and `page` is a `*pagination.PageCursor[anthropic.BetaManagedAgentsCredential]`, so the credentials come back in a paginated wrapper instead of a bare slice.